Everything for a wholesale bakery's standing-order agent should live in one tidy file, the developer decides: the log level, the listening address, and a cloud access key pasted at the bottom.

Self-hosted Claude Managed Agents splits those into two groups. The server reads its settings from a single YAML file, which is `compose.config.yaml` on Docker Compose and the `server.config` value of the server Helm chart on Kubernetes. The log level and the address belong there. The access key doesn't, because credentials never go in that file.

A credential has two routes to the server. It can arrive as an environment variable, or the server can use the identity that the cloud attaches to the host. The bakery's developer therefore deletes the key from the YAML, keeps the ordinary options where they are, and supplies the credential by one of those two routes.